**Q: I'm reviewing a teammate's pull request that upgrades us to `anthropic` Python SDK 1.x. How do I tell whether each new `await` on a raw response belongs there?**

Check which client produced the value. Body reads such as `parse()` and `text()` are awaited when `.with_raw_response` hangs off an `Async*` client like `AsyncAnthropic`, or when the `.with_raw_response...(...)` call itself carries an `await`. The enclosing function alone does not decide it, so an `async def` is not enough evidence.

Next, confirm that each edited value really comes from a `.with_raw_response.` call, tracing it through variables, return values and test fixtures. A `.parse()` or `.text` on an unrelated object should be left as it was. Finally, look for anything that ended up awaited twice and remove the extra `await`.